**Troubleshooting: a self-hosted Managed Agents worker exits with an error about the environment key**

*Applies to:* Claude Managed Agents (beta) when each session runs in its own self-hosted sandbox.

*Symptom:* The worker in the sandbox exits with an error that mentions the environment key, and no tool calls run.

*Causes:* The worker has neither a usable secret nor an environment key. The secret is the per-session credential carried by a claimed work item. A worker that predates secret-only authentication fails in the same way.

*What to avoid:* Don't add `ANTHROPIC_ENVIRONMENT_KEY` to the sandbox, even though the message names it. That key opens every session in the environment, and commands the agent runs can read the worker's environment variables. Your API key doesn't belong there either.

*Check 1: the worker's version.* Running on the secret alone needs at least:

| Worker | Minimum version |
| --- | --- |
| `ant` CLI | 1.32.0, or 1.33.0 for memory stores |
| Python SDK | 1.5.0 |
| TypeScript SDK | 0.125.0 |
| Go SDK | 1.72.0 |

*Check 2: delivery of the secret.* With `ant beta:worker poll --on-work`, your script receives the work item as JSON on standard input. It must read the `secret` field and forward it to the sandbox as `ANTHROPIC_WORK_SECRET`. This script does both and needs `jq` on the poller host:

```bash
#!/bin/bash
ANTHROPIC_WORK_SECRET="$(jq -r '.secret // empty')"
export ANTHROPIC_WORK_SECRET
mkdir -p "/host/outputs/$ANTHROPIC_SESSION_ID"
exec docker run --rm \
  -e ANTHROPIC_SESSION_ID -e ANTHROPIC_WORK_ID \
  -e ANTHROPIC_ENVIRONMENT_ID -e ANTHROPIC_BASE_URL \
  -e ANTHROPIC_WORK_SECRET \
  -v "/host/outputs/$ANTHROPIC_SESSION_ID":/workspace \
  your-image
```

While debugging, don't print the secret to a log, and make sure it goes only to the sandbox serving its own session.